Five more months of reliable knowledge and a base price 20% lower separate one model from the verification-gated Claude Mythos 5. Where Claude Mythos 5 has a Jan 2026 reliable knowledge cutoff and costs $10 / $50 per MTok (input / output), this model has Jun 2026 and costs $8 / $40. Context (1M), max output (128K), always-on adaptive thinking and default effort `high` on the Claude API are identical. The model is Claude Fable 5.2.